An integrations engineer reviewing how swap values get written to TRES Finance wants to know the exact call and whether a new value such as 1234.56 is sent as a number. The tres-asc845-swap-reprice-skill in the TRES Finance plugin for Claude Code uses this GraphQL mutation:

```graphql
mutation SetManualFiatValue($id: ID!, $newFiatValue: String!, $currency: String) {
  setManualFiatValue(id: $id, newFiatValue: $newFiatValue, currency: $currency) {
    subTransaction {
      id
      fiatValue
      isManualFiatValue
    }
  }
}
```

The variable `$id` has type `ID!` and `$newFiatValue` has type `String!`, while `$currency` is a plain `String`. The answer to the engineer's question is no: `newFiatValue` must be passed as a string. The selection returns the subtransaction's `id`, `fiatValue` and `isManualFiatValue`.